# How PR Steward behaves at its spend limits

PR Steward is a Claude Code feature that works on GitHub pull requests. It pushes commits that address review feedback and attempts to fix failing checks and resolve merge conflicts. Usage credits pay for that work, and several limits bound it.

PR Steward's own monthly limit is set in **Organization settings > Usage**, under **Services**, in the **PR Steward** row. That row doesn't exist until PR Steward has been turned on for the first time. Two further limits belong to each repository, the spend cap and the repository's monthly spend limit, and both are changed in the repository's **Edit** dialog on the **Claude Ship** page.

Whichever limit PR Steward reaches, it leaves a comment on the pull request. What happens next depends on the limit.

At its monthly limit, or at the organization's usage-credit limit, PR Steward pauses. Once usage credits can pay again, the next push or comment brings it back.

A repository's monthly spend limit acts more gradually. PR Steward pauses on each pull request only after a quiet period there, and until then it continues to work, responding to new pushes and comments. In a self-hosted environment it stops rather than pauses, so a person with write access has to start it again. Spend can pass the limit first in either case.

The spend cap ends work on a single pull request. PR Steward stops there, possibly after spend has gone past the cap, and someone with write access can restart it with the full cap available. The cap can also renew without a restart: when work on one pull request lasts more than about a week, PR Steward can start a new cloud session, and the full cap applies again.